While Anthropic finishes deleting a storage destination for Enterprise Frontier Safeguards (beta), that destination is unavailable for use. This holds whether the destination is a customer's Amazon S3 bucket or a customer's Google Cloud Storage bucket. Under **Storage destinations** on the Data retention page of the Claude Console, a destination in this state is labeled **Deleting**.